**Reviewing a PR that schedules our ticket-escalation agent for 2:15 AM Chicago time. Anything to flag? Each night has to run exactly once.**

Flag the time. A Claude Managed Agents scheduled deployment (beta) matches its cron expression against the local wall clock, and 2:15 AM sits inside the 1-3 AM window where daylight saving transitions cause trouble. Times that don't exist on the spring-forward day are skipped, and times that occur twice on the fall-back day fire twice.

Since a missed or duplicate execution is unacceptable for this job, ask the author for one of two changes: move the run outside 1-3 AM local time, for example to 4:15 AM, or define the schedule in UTC.